**Nothing follows the summary, so nothing can fail**

Consider a `claude-sonnet-5-5` assistant that compacts its whole history each time and carries no earlier turns past the block. It can ignore how summaries affect reasoning, and so can a tool that strips thinking blocks before every call. The situation changes once an application both returns thinking blocks to a model that verifies them and retains turns behind a compaction block, its own summary or a cut. That combination is what the Claude API's beta rules for compaction with preserved thinking (header `compact-2026-09-04`) cover.